**Q: Honest question from a project lead with too many documents already: what does writing an Agent Requirement Document early actually buy me?**

Anthropic's forward deployed engineering (FDE) team points to three things. First, surfacing risks and dependencies in each part of the Agent Requirement Document (ARD) during discovery gives each one an owner and time to be resolved alongside the build. The same issues found the week before go-live are the surprises that typically push the timeline out. Second, the draft is an early indication of whether the scope is too narrow to scale or too wide to be technically feasible. Third, by the end of discovery the ARD is the working document from which the agent's design starts.